**Briefing: evaluating applied and global health projects**

**Subject.** The Optimization Function Selection skill in the bio-research plugin, published in Anthropic's anthropics/knowledge-work-plugins repository, and its treatment of projects that solve practical problems.

**Starting principle.** The skill's rule is "Pick the right optimization function," meaning that each type of project calls for its own metrics. Because "value is in the eye of a belief system," the scientist must state the value creation framework explicitly and lead with it.

**Identifying the project type.** In the five-minute Phase 1, Project Categorization, Claude asks for the primary goal: understanding how biology works (A), enabling new experiments or capabilities (B), solving a practical problem (C), or something else (D). It asks for a 1-2 sentence picture of success in 3-5 years. It also asks who would care: academics in the subfield, the broader scientific community, clinicians or practitioners, industry, the public or specific communities, or all of these. The answers guide Claude toward the right optimization function.

**How the applied framework differs.** Basic Science weighs the amount learned against the generality of the object of study, and Technology Development weighs breadth of use against criticality for the application. The third framework, Typical Invention/Application, asks "How much good? × For how many people?" The skill describes it as useful for translational work, frugal science and global health.

**Examples.** The Foldscope is a paper microscope accessible to millions of students globally. A neglected tropical disease intervention can be measured in quality-adjusted life years per $100. A medical device can be measured by the number of patients who can access treatment.

**Questions to answer.** What problem does this solve, how many people have it, how much better is their life once it is solved, and what is the cost per person helped?